**Advisor tool: Opus models on Google Cloud (Anthropic managed)**

The advisor tool pairs an executor model, which generates most of the tokens, with an advisor model that provides strategic guidance. In the Messages API beta on Claude Models on Google Cloud (Anthropic managed), its supported Opus models are Claude Opus 5.6, Claude Opus 5.5, Claude Opus 5, Claude Opus 4.8, Claude Opus 4.7 and Claude Opus 4.6.